**We haven't called one of the Claude models in ages. Does the Claude API's cap on usage growth shrink all the way to zero when a model sits idle?**

It shrinks, but it has a floor. The cap you're describing is the ramp limit, which restricts how fast your organization's token usage on a model can grow. It is based on your highest per-minute usage of that model in the recent past, so it comes back down after a period of lower usage.

The floor is a starting amount, and the ramp limit never falls below it, even when your organization hasn't used the model recently. That starting amount varies by model and can change. When you return to the model, begin at a low rate and build traffic up gradually.